**iOS and iPadOS support in the Zoom Meeting SDK for Web**

On iOS and iPadOS, the Zoom Meeting SDK for Web's features are determined by the iOS version, not by the browser version. Every browser there, Chrome and Firefox included, uses the same WebKit engine. The browser support reference in the partner-built Zoom plugin for Claude lists three thresholds: iOS 15.2+ brings SharedArrayBuffer support, iOS 16.4+ brings 720p in landscape mode and WakeLock, and iOS 17+ has improved WebRTC performance.